**`MCP_CONNECTION_NONBLOCKING`**

`MCP_CONNECTION_NONBLOCKING`, when set to `0`, makes Claude Agent SDK startup wait for the whole batch of Model Context Protocol (MCP) server connections. The wait happens before Claude Code sends the init message, the `system` message that reports each server's status. By default it lasts up to 5 seconds, and `MCP_CONNECT_TIMEOUT_MS` changes that cap, in milliseconds. Reaching the cap doesn't drop a server: any server still pending goes on connecting in the background.